To enter an external Zoom meeting with an OBF (On-Behalf-Of) token, a Meeting SDK bot follows an order laid out in the bot-authentication reference of the partner-built Zoom plugin (anthropics/knowledge-work-plugins). First comes the always-required JWT signature. Next the bot requests the token for that meeting number:

```javascript
const obfToken = await getOBFToken(accessToken, meetingNumber);
```

Retry logic then covers the wait until the authorizing user has joined, and the last step passes `obfToken` to `ZoomMtg.join`. This four-step sequence is what the reference calls the post-February 2026 flow for external meetings.